One private MCP server can serve both an agent session and a direct API call. In the first case it is added to an agent during creation of a Claude Managed Agents session; in the second it is called from the Messages API. Either route depends on the tunnel stack already running in your network. The Claude Platform feature behind both is MCP tunnels, which is in research preview and requires requesting access.